**Scheduled deployments on self-hosted environments: resource limits**

Scheduled deployments in Claude Managed Agents (beta) that target a self-hosted environment are held to the resource rule that governs sessions there. A `memory_store` resource is supported, while `file` and `github_repository` resources are not. When a session running in a self-hosted sandbox needs input files of its own, you stage files for the session instead of attaching them as resources.